A live roster of a Zoom video session in React needs every participant's identifier, name and video state. That data arrives as an array of Participant objects, where `userId` can serve as the React key, `displayName` gives the label and `bVideoOn` tells whether video is on. The array, available in real time and with reference stability, comes from the `useSessionUsers()` hook of `@zoom/videosdk-react`.

```tsx
const participants = useSessionUsers();

participants.map(p => <div key={p.userId}>{p.displayName}</div>);
```